A developer of an online chess-coaching site knows where to send students so they can log in with Claude, but not what to attach to the address. The authorization URL for Sign in with Claude (beta) takes eight query parameters. `state` and `nonce` are random values checked later, and `code_challenge` is the `S256` hash of a secret PKCE code verifier. This Python code builds the URL:

```python
import secrets
from urllib.parse import urlencode
from authlib.oauth2.rfc7636 import create_s256_code_challenge

state = secrets.token_urlsafe(32)
nonce = secrets.token_urlsafe(32)
code_verifier = secrets.token_urlsafe(64)

query = urlencode(
    {
        "response_type": "code",
        "client_id": "clid_01ABcDeFgHiJkLmNoPqRsTuV",
        "redirect_uri": "https://app.example.com/claude/callback",
        "scope": "openid email",
        "state": state,
        "nonce": nonce,
        "code_challenge": create_s256_code_challenge(code_verifier),
        "code_challenge_method": "S256",
    }
)
authorize_url = f"https://auth.claude.com/oauth/authorize?{query}"
```

He substitutes his own client ID and redirect URI, saves `state`, `nonce` and the verifier with the student's browser session, and redirects to `authorize_url`.